Two terminal tabs are open on Hana's MacBook, each running Claude Code for a different client project. In the first, Claude finished clicking through a prototype an hour ago. She now asks the second to launch another app and test it, and the attempt fails with an error that names the first session.

Computer use, the Claude Code CLI capability for controlling macOS apps on screen (Pro, Max and Ultra plans; public beta on Team and Enterprise), serves one session at a time. A session takes a lock at its first computer use action. The lock is released when that session exits, and finishing the task does not release it. Hana's first tab looks idle, but it is still running and still holds the lock.

She should exit the session named in the error, then repeat her request in the second tab.